**I resumed a Claude response with a resumption token and then that stream failed too. Is the token spent? Do I need a new one?**

Use the one you already have. With Resumable Messages, a beta feature of the Claude Messages API, a stream that fails on a request that sent a resumption token is handled by sending that request again with the same token.

A resumption token can arrive in the `message_delta` event when a stream on a request with Resumable Messages enabled reaches `max_tokens` or the server timeout. Keep the resuming request and its token available while its stream is running, so you can resend them if the stream fails.